# Declaring a Claude skill with `anthropic_beta_skill`

A Claude skill is a directory of files with a `SKILL.md` at its root. The Anthropic Terraform provider, kept in the GitHub repository anthropics/terraform-provider-anthropic, manages skills through a resource named `anthropic_beta_skill`, which is the beta version of `anthropic_skill`. The provider itself is public beta, pre-release software, and breaking changes may require updates to a configuration.

Each file of the skill gets its own `file` block. All of the files belong in one top-level directory, and `SKILL.md` sits at the root of that directory. The list has to be complete, since a newly published version contains only the files that the resource declares.

```terraform
resource "anthropic_beta_skill" "example_beta_skill" {
  display_name = "House SQL style"

  file {
    path    = "sql-style/SKILL.md"
    content = <<-EOT
      ---
      name: sql-style
      description: Write SQL that follows the team's house style.
      ---

      Lowercase keywords, one clause per line, CTEs over nested subqueries.
    EOT
  }

  file {
    path    = "sql-style/conventions.md"
    content = "- lowercase keywords\n- one clause per line\n- prefer CTEs\n"
  }
}
```

In this configuration the top-level directory is `sql-style`. Both blocks set the required `path`, which locates the file inside the skill, and both supply their text through `content`, which takes UTF-8 text. The alternative is `source`, the path of a file on disk to upload. A block sets exactly one of those two attributes.

The `display_name` argument is optional. It is a single-line label limited to 255 characters, and leaving it out makes the label default to the `name` in `SKILL.md`, which here would be `sql-style`. A later change to `display_name` replaces the skill, and replacement deletes every version that has been published.